A status page for a Claude batch job might show five figures: requests still running, requests that worked, requests that failed, requests that were canceled and requests that expired. The Message Batches API supplies these as `processing`, `succeeded`, `errored`, `canceled` and `expired`. Immediately after a two-request batch is created, the first reads 2 and the other four read 0. The five counters sit together in one object on the Message Batch, called `request_counts`.